An account executive at an email-drafting platform asks a developer to make an exception for a promising prospect and serve it with zero data retention (ZDR) on Claude Platform. The prospect appears on Anthropic's eligibility list but has no agreement with the platform.

On the models that the eligibility check covers, two groups of end customers (a platform's own customers) are eligible:

- Those on Anthropic's eligibility list that have a direct agreement with the platform.
- Others with that direct agreement that meet criteria Anthropic approved in writing.

A platform must not start serving anyone else with ZDR. The prospect lacks the direct agreement, so its place on the list doesn't make it eligible. A signed customer that is neither on the list nor meets approved criteria is also outside both groups.